# Worked example: removing the Claude Code GitHub Action while keeping Code Review

Priya's repository was connected through quick setup (`/install-github-app`). She selected both the `@claude` mentions workflow and the pull request review workflow, and she authenticated with a Claude API key. Her team now wants the Claude Code GitHub Action removed, but it still uses Code Review, a separate product that reviews every pull request automatically without a workflow.

**Workflows.** She opens `.github/workflows/` and looks for files that use `anthropics/claude-code-action`. Quick setup created `claude.yml`, and because she picked the review workflow it also created `claude-code-review.yml`. She deletes both files. With the workflows gone, the action no longer runs.

**Secrets.** She deletes the `ANTHROPIC_API_KEY` repository secret. A repository that authenticated with a subscription token would have `CLAUDE_CODE_OAUTH_TOKEN` to delete instead. She also checks the organization-level Actions secrets, where a credential shared across repositories would be stored, and finds none.

**The key itself.** Removing a secret from GitHub does not revoke the credential it held, so her API key is still valid at this point. Nothing else uses the key, and she wants it retired entirely, so she deletes it in the Claude Console at platform.claude.com.

**The app.** The Claude GitHub App can be uninstalled in repository or organization settings under GitHub Apps. That step is right only when no other Claude feature, such as Code Review or web auto-fix, uses the app. Priya's team depends on Code Review, so she leaves the app installed.